# How to exchange an authorization code in Claude Platform OAuth (beta)

These steps turn a customer's approval of a `billing:attribution` connection, which bills the customer's Claude organization, into tokens.

1. **Watch the clock.** The `request_uri` returned by the pushed authorization request (PAR) endpoint lasts 10 minutes, and the authorization code delivered to your callback lasts 5 minutes. Each can be used once.
2. **Reuse the redirect URI.** Send the same `redirect_uri` that the authorization request carried. That value has to match one of the app's registered URIs exactly. An app can register up to 10, with no prefix or wildcard matching, except that a local-development entry such as `http://localhost:*/callback` matches any port.
3. **Post to the token endpoint** with the code, the PKCE code verifier, and the client authentication parameters. The client assertion is a JWT issued by your identity provider.

```bash
curl https://auth.claude.com/v1/oauth/token \
  -H "Content-Type: application/x-www-form-urlencoded" \
  --data-urlencode "grant_type=authorization_code" \
  --data-urlencode "code=$CODE" \
  --data-urlencode "redirect_uri=$REDIRECT_URI" \
  --data-urlencode "code_verifier=$CODE_VERIFIER" \
  --data-urlencode "client_id=$CLIENT_ID" \
  --data-urlencode "client_assertion_type=urn:ietf:params:oauth:client-assertion-type:jwt-bearer" \
  --data-urlencode "client_assertion=$CLIENT_ASSERTION"
```

4. **Save `connection_id` now.** An ID like `ocon_01HV9Z` arrives with this grant, and later refreshes leave it out.
5. **Read the remaining fields.** Expect `access_token`, `token_type` set to `Bearer`, `expires_in` of at most `3600` seconds, and `scope` set to `workspace:inference` regardless of what you asked for. `refresh_token_expires_in` is there only if a `refresh_token` is.
6. **Schedule from the response.** An access token lives up to 1 hour. A refresh token lives up to 1 year counted from this exchange, and refreshing adds no time. When `expires_in` or `refresh_token_expires_in` is present, use that number rather than the general figure.